**Q: How much should I spell out when asking Claude Cowork to reconcile a bank statement? Do I need to describe the matching?**

Spend your prompt on the result you want: a reconciliation report, correcting journal entries, or both. Claude handles the matching. In Cowork, it reads your bank statements and chart of accounts from a folder and cross-references every transaction against those source documents. A prompt like this works:

```
I need to reconcile my January 2024 bank statement. I've uploaded my checking account statement export and my current chart of accounts.

Can you analyze the transactions, match them to the right accounts, and flag anything that doesn't line up? If there are discrepancies, I'd love journal entries to fix them.
```